The Claude Code plugin that Stefan maintains for an engineering consultancy has grown, and he is thinking of sorting its helper files into subfolders. He wants to know what each helper will be called once he does.

The agent-development skill in the plugin-dev toolkit says that plugin agents, the autonomous subprocesses defined in Markdown files under `agents/`, are namespaced automatically. Namespacing determines the full name an agent goes by. The skill lists two forms:

- Single plugin: `agent-name`
- With subdirectories: `plugin:subdir:agent-name`

In the second form, the plugin, the subdirectory and the agent's name are joined with colons. Stefan doesn't build that longer string himself, since the namespacing is automatic. He keeps the `name` field in each file's frontmatter to lowercase letters, numbers and hyphens, and expects the agents he moves into subdirectories to take the three-part form.